**Adding a plugin marketplace from GitLab, Bitbucket or GitHub Enterprise Server**

A team whose Claude Code plugin marketplace sits on a git host other than github.com should hand its users a complete URL. This applies to GitHub Enterprise Server as well as GitLab and Bitbucket, since Claude Code reads a short `owner/repo` pair as a github.com repository every time. With `git` installed and the host reachable from their machine, users type this in a session:

```text
/plugin marketplace add https://gitlab.example.com/team/plugins.git
```